Drawing a data-flow diagram for a shipyard's parts-lookup assistant, a developer reads "not stored" next to a feature and erases every storage box. He also reuses the same diagram for traffic that reaches Claude through a host other than Anthropic's own API address.

His organization is adopting Enterprise Frontier Safeguards zero data retention (EFS ZDR), a Claude API data handling arrangement that is in beta, and the diagram needs three corrections. First, under EFS ZDR "not stored" means not stored by Anthropic. Sealed Safety Data goes to the customer's own storage, so one box stays on the shipyard's side. Second, the EFS ZDR ratings in the feature eligibility tables cover `api.anthropic.com` only, so they say nothing about other hosts. Third, EFS ZDR applies once the organization's setup takes effect, which means the diagram describes the period from that point on.